Three numbers bound what an MCP App can send to Claude: 8,000 characters in total, three line breaks in a row, and 64 spaces or tabs in a row. The character total adds up every block and then adds one for each block beyond the first, so a message with three blocks counts two more than its text. Going past any of these maximums gives Claude grounds to refuse the message. The limits cover the `text` blocks passed to `app.sendMessage`.